**Building one playbook side without disturbing the other**

Sales and purchasing playbooks in the commercial-legal plugin (Anthropic's claude-for-legal repository) can be built one at a time. Where the opposite side already has content, Claude is instructed not to change it. Where both are still empty, the chosen side gets built and its counterpart stays a placeholder pointer until a later `--side <other>` run fills it. A marker in `## Playbook` then records the state: `sales` or `purchasing` for a single built side, `both` once each is populated. That marker is `**Active side:**`, updated by the cold-start-interview skill's `--side` mode.

```
/commercial-legal:cold-start-interview --side purchasing
```